`ac360-capability-router` is one of the skills in the BlackRock Advisor Center plugin, listed in the Claude marketplace. It routes Advisor Center workflow requests in two situations: when the request belongs in the Advisor Center web experience, or when no other loaded skill or direct tool can complete it. The listing gives a request to open the tax evaluator and a request to run a tax analysis as cases where the skill is used.